**How to extend Claude Security to more teams and watch the cost**

These steps are for administrators and Project leads who have tried Claude Security with one team and want to widen its use. Claude Security is a beta feature available to Claude Enterprise accounts. Its Projects are groups of up to eight repositories, and each Project is a unit of both access control and billing.

1. **Decide who can create Projects.** Admins use custom roles to choose which RBAC (role-based access control) roles are allowed to create Claude Security Projects.
2. **Decide who reaches across all Projects.** Custom roles also determine who can view, triage, or manage every Project.
3. **Give each Project someone to run it.** Create one Project per service or team, then assign the Full role to the member responsible for it. Full lets that person manage the findings, change the settings, and control who has access.
4. **Choose how widely each Project is shared.** Roles for specific members are one option. When everyone should be included, share the Project with your whole organization.
5. **Check spending per Project.** In a Project's settings, open **Usage**. It reports the cost for the month to date along with the cost per day.

Step 5 matters more as teams join. Scans are charged at direct token cost with no additional platform fee, and costs scale with the size of the repositories and how often they change. Once Claude Security is enabled, you can also set a separate spend limit for the feature.